**Whether a new session is needed after installing a language server**

You have just installed the language server binary that a Claude Code code intelligence plugin couldn't find, and the next move depends on where it landed. When its directory is already on the `PATH` of the shell that launched `claude`, Claude's next edit to a matching file makes Claude Code try the server again. When the directory is absent from that `PATH`, open a shell whose `PATH` includes it and begin a new session there.